# Decision guide: tuning work that Claude Code runs outside the main conversation

Subagents, workflows and background work have their own environment variables. Start from what you want to change.

**To choose how long their prompt cache lasts,** set `CLAUDE_CODE_SUBAGENT_PROMPT_CACHE_TTL`. TTL means time to live, the lifetime of a cache entry. Claude Code accepts exactly two values, `5m` and `1h`, and applies the choice to requests outside the main conversation, such as subagents, workflows and background work. Weigh the price before picking `1h`, because the API bills 1-hour cache writes at a higher rate. The variable requires Claude Code v2.1.242 or later.

**If another cache control is already configured,** check which one wins. This variable beats the `subagentPromptCacheTtl` setting and also beats `ENABLE_PROMPT_CACHING_1H`. It loses to `FORCE_PROMPT_CACHING_5M`, so a `1h` choice doesn't hold while that override is in force.

**To give delegated agents a default effort level,** set `CLAUDE_CODE_SUBAGENT_EFFORT` to `low`, `medium`, `high`, `xhigh` or `max`. It covers subagents and workflow agents, on v2.1.315 or later. It is the wrong tool for forks, forked skills or teammates, none of which it affects.

**To shorten the `/tasks` view,** set `CLAUDE_CODE_SUBAGENT_HISTORY` to `0`. That hides the **Earlier in this session** row, which lists subagents that have already ended.

A settings file applies these choices every time `claude` runs:

```json
{
  "env": {
    "CLAUDE_CODE_SUBAGENT_PROMPT_CACHE_TTL": "5m",
    "CLAUDE_CODE_SUBAGENT_EFFORT": "high",
    "CLAUDE_CODE_SUBAGENT_HISTORY": "0"
  }
}
```